**Can the Box plugin for Claude Code pull data out of documents, or summarize them? I assume it goes beyond file management.**

Your assumption matches what the plugin's listing in the Claude plugin marketplace says. The Box plugin lets you use Box AI from Claude Code, and the listing names three uses for it: answering questions, summarizing documents and extracting data from your Box content. Both tasks that you mention, summaries and data extraction, are on that list. The listing presents these Box AI uses alongside the plugin's other functions, which are searching files, organizing folders and collaborating with your team.